**`content.head` and `content.body` in a Zoom message card**

`content.head` and `content.body` are the two parts under `content` in a Zoom Chatbot API message card, the card-like JSON structure used for Team Chat chatbot messages. The team-chat skill of the partner-built Zoom plugin for Claude gives the high-level shape this way:

```text
content.head: title + optional subhead
content.body: array of blocks
```

The head carries the card's title and may add a subhead. The body is an array whose items are blocks.